`coworkTabEnabled`, `chatTabEnabled` and `chatAdvancedFileAnalysisEnabled` are Claude Desktop managed configuration keys that triggered no in-app warning for users in v5.11492.0 (2026-11-12) and later. Logs and the diagnostic report still listed them. Older installs were different: versions 4.16336.0 to 5.1231.2 could still show the warning from November 17, 2026, as long as one of the three keys was still set.